**Q: Our team calls Claude through AWS, and a sister team uses the Anthropic-managed offering on Google Cloud. Can both have Claude read a URL in a plain Messages request, and does the model choice matter?**

Both teams can. The feature is the web fetch tool, which retrieves the full content of webpages and PDF documents. Claude Platform on AWS and Claude Models on Google Cloud (Anthropic managed) offer it through the Messages API, as does the Claude API itself, and on all three it is available on all models. Add it to the request's `tools`:

```python
tools=[{"type": "web_fetch_20250910", "name": "web_fetch", "max_uses": 5}]
```

Model choice matters for one optional capability. Dynamic filtering, where Claude writes and runs code to trim fetched content, is available with Claude 4.6 and later models and Claude Mythos Preview.